**Worked example: three weeks out, behind on a prep course, running `/law-student:study-plan`**

Suppose a student runs the study-plan skill from the Law Student plugin in Anthropic's claude-for-legal repository. The bar exam is three weeks away, and the student has stopped following a commercial prep course's calendar because its pacing did not fit their life.

**First check: the profile.** The skill reads `Prep course` in `~/.claude/plugins/config/claude-for-legal/law-student/CLAUDE.md`. Here the field names a structured commercial course, so Step 2.5, "Supplement vs. replace," applies. Had the field said `self` or `N/A`, the step would be passed over, as no course would exist to supplement.

**The student's choice: replace.** The prep-course calendar is dropped, and the skill takes responsibility for the whole plan, including subjects, hours, phases and schedule.

**Second check: the calendar.** Three weeks is under the four-week line, so the plan is built in cram mode. The skill tells Claude to warn the student that high-yield topics come ahead of full coverage and that gaps will remain.

**Allocating subjects.** Under 80/20 prioritization, the biggest share goes to Civ Pro, Evidence, Con Law and Contracts, which the skill identifies as the MBE subjects that have historically appeared most. Narrower subjects receive minimum viable coverage.

**Filling the days.** Every day has an MBE block. Essay practice falls on alternate days. Each week includes one simulated exam.

**The last stretch.** The final 2-3 days are for tapering and sleep, and no hard drilling is placed on the day before the exam. According to the skill, students who cram through the night before score worse.